**First week with tools and one response held three `tool_use` blocks. Did I misconfigure something?**

I sent a normal Claude API request with my tool list and nothing else special.

**Answer:** Nothing is misconfigured. You're seeing parallel tool use, where Claude requests several tool calls in a single response. It is on by default, so there is no opt-in step. Claude 4 and later models make parallel calls whenever a request benefits from multiple tools.

It's the opposite behavior that needs a setting. To switch parallel calls off, put `disable_parallel_tool_use: true` inside the `tool_choice` object, not at the top level of the request:

```json
{"type": "auto", "disable_parallel_tool_use": true}
```

With type `auto`, Claude then calls at most one tool per response.